Farah, a solutions architect, learns that her company and another firm in her Model Context Protocol (MCP) interest group may both pursue the same contract. She considers asking at the next session whether they plan to bid, and mentioning a rumor that industry capacity is about to grow.

Neither topic is allowed under the MCP Antitrust Policy. Its rules cover Project Meetings, meaning project-related or sponsored meetings, conference calls and other forums. There, participants must not, in fact or appearance, discuss or exchange information on bids or intentions to bid for particular products, on procedures for responding to bid invitations, or on specific contractual arrangements. The same ban covers actual or projected changes in industry production, capacity or inventories. Farah keeps both the contract and the rumor out of the session.